**`npm` works in PowerShell but not for Claude**

On his Windows PC, Marek can run `npm` from PowerShell without trouble, because he added its folder to `PATH` in his PowerShell profile. In a local session in the Code tab of Claude Desktop, where Claude Code runs on his own machine, the tool isn't found.

The cause is that Claude Desktop on Windows doesn't read PowerShell profiles. `PATH` lists the folders the system searches for programs such as `npm`, and an addition made only in a profile doesn't reach Desktop.

The fix has two parts. Marek sets `PATH` in his Windows user or system environment variables, including the folder that holds `npm`. Then he quits and reopens Desktop. Although most variables for local sessions go into a saved local environment, `PATH` is one of the exceptions and follows these separate steps.